Each `fallbacks` entry in server-side fallback, the Claude API beta that retries refused requests on another model, supports five fields: `model`, `max_tokens`, `output_config`, `speed` and `thinking`. An entry that sets a field reserved for the request gets a 400 `invalid_request_error`:

```text
fallbacks.{index}: '{field}' is not a supported field. Supported: model, max_tokens, output_config, speed, thinking.
```

Remove the named field from the entry.